Going through the month's charges, a finance lead named Grace spots Claude seats that nobody remembers buying. Her company is on a self-serve Team plan, and an admin recently posted the organization's invite link, the shareable URL for joining without an individual email invitation.

The charges follow from how seats are assigned. Anyone who joins via the link gets the lowest available seat tier. When no seats are available on a self-serve Team or Enterprise plan, a seat is purchased automatically and charged to the organization, which is what Grace is seeing.

Other purchase routes behave differently. On sales-assisted plans and plans bought through AWS Marketplace, no seat is purchased when none is free, and the person's request waits for an admin to review it. To halt link joins, an Admin can disable the link.